Anthropic's SDK rewrites two parts of each request it sends to Claude Models on Google Cloud (Google managed). It takes the `model` value given in code and moves it into the Agent Platform endpoint URL. It also sets `anthropic_version`, using the same API version that it uses with the Claude API. In Python, that leaves an ordinary Messages call:

```python
from anthropic import AnthropicVertex

client = AnthropicVertex(project_id="MY_PROJECT_ID", region="global")
message = client.messages.create(
    model="claude-sonnet-5-6",
    max_tokens=1024,
    messages=[{"role": "user", "content": "Hey Claude!"}],
)
```